A biostatistician reviews a protocol that tests one main result and several supporting ones, and the sponsor hopes to make a claim from one of the supporting results. He needs to know what the analysis plan must account for.

Section 3 Objectives and Endpoints of the FDA clinical protocol template, an asset of the clinical-trial-protocol skill in Anthropic's anthropics/healthcare repository, states that primary and secondary endpoints should be adjusted for multiplicity, meaning the testing of several endpoints in one study. If a claim is sought for the secondary endpoints, the statistical plan for multiplicity adjustment should be aligned with those objectives.

He therefore builds the adjustment around the secondary objective the sponsor cares about. The template also recommends a short list of secondary endpoints, because the chance of demonstrating an effect on any of them after appropriate correction becomes increasingly small.